An unchecked containment location has an unknown quantity of suspect parts, yet `null` is not allowed for it in the structured nonconformance report (NCR) record. The contract `shared/contracts/ncr.md` requires both `qty` and `uom`, so the entry becomes `qty: 0`, `uom: <the part's unit>`, `checked: false`. Quietly emitting a null is ruled out. A way to express "unknown" in the payload would have to be raised as a contract change with its owner. This convention is laid down by `ncr-writeup`, a skill in Anthropic's Claude for Manufacturing plugin.